**A Claude Code session that won't start after a sandbox settings error**

A session that refuses to start can trace back to an error in a settings file that enables the sandbox. As of Claude Code 2.1.359 (January 5, 2027), certain mistakes in such a file halted startup, and the release labeled this breaking. Correct the file first, and afterward restart whatever runners you operate. The kinds of session affected were self-hosted ones, those launched with `claude -p`, and those run through the Agent SDK.